**Is there a Claude plugin for U.S. housing market data, and whose data does it use?**

Yes. Fragua Data USA is a plugin listed in the Claude marketplace on claude.com, and it supplies U.S. real estate market data. The data comes from Fragua by Atlas Real Estate Analytics. The marketplace listing sums the plugin up in one line: "U.S. real estate market data from Fragua by Atlas Real Estate Analytics." As both the name and that description indicate, the coverage is the United States. The listing page for Fragua Data USA carries an "Add to Claude" link, which opens in a new tab.